Aisha leads a six-person design studio and is writing a short house rule for adding outside tools to Claude. Her draft is one line long: "If it has a checkmark, go ahead."

A label alone doesn't settle the question, since the same safety advice covers every third-party connector in Claude, whether it is Verified, Community or Custom. Three habits belong in her rule. Connect only to servers from developers and organizations the team trusts. Carefully review the permission scopes a connector requests during authentication. Keep monitoring for unexpected changes in tool behavior after connecting. The last habit matters because a connector's developer controls which tools it exposes and can change them at any time, including after a Verified review. The checkmark isn't a security audit, so these steps apply to checkmarked connectors too.